# Preparing to roll out the Claude Code CLI in Claude for Government

IT administrators should work through these steps before installing the Claude Code command-line tool on agency devices and connecting it to Claude for Government.

1. **Request access.** Claude Code is an early access offering in Claude for Government. Contact your Anthropic representative to ask for it on behalf of your agency.

2. **Turn the product on.** Have a tenant administrator or an organization owner open the **Config** page, find **Product availability**, and enable the **Claude Code** switch. The default is off. Until someone turns it on, users can sign in, but Claude Code exits immediately afterward.

3. **Check each user's account.** Claude Code signs people in to the accounts they have in the Claude for Government portal. Two things must be true for every user: a routing rule covers them, and their seat tier has at least one model enabled.

4. **Confirm the installed version.** The setup needs Claude Code 2.1.336 or later. Run this in a terminal on the device:

   ```bash
   claude --version
   ```

5. **Open the network paths.** Two programs need connectivity. Claude Code must reach the gateway address, which is the Claude for Government address it connects to, over HTTPS on port 443. The user's browser must reach the sign-in hosts, and these are the same hosts that Claude Desktop needs.

After these five checks pass, the remaining work is to deliver the managed settings that point each device at the agency's Claude for Government sign-in.